If an error strikes while an application is holding Claude's `wait` call (delaying its answer until a slow tool finishes), the stored conversation could end up with a `tool_use` block that has no result. Deferring storage avoids this: a response enters `messages` only after all of its calls have results. Anthropic's example Python async tool loop for the Messages API works this way, so at shutdown the held wait call is absent from the history and requires no reply.